**Data exposure when Claude fetches a web page**

Fetched URLs and request metadata might be kept by a website's publisher, following that publisher's own policies. On Anthropic's side, fetching through the Messages API can fall under zero data retention (Legacy, or Enterprise Frontier Safeguards in beta), though it isn't HIPAA eligible. Dynamic filtering, which runs on code execution, removes ZDR eligibility by default in `web_fetch_20260209` and later. This tool field disables it:

```json
"allowed_callers": ["direct"]
```

These terms describe the web fetch tool, `web_fetch`.